John Albert of Anthropic's business development team said in his August 7, 2026 article that he leans on two lighter Claude skills for administrative work. He built the first to watch Gmail and Google Calendar and notify him of meeting no-shows and prospects going dark, so he can follow up quickly. The second uses the team's CRM connector to scan for all new leads and draft a personalized first touch, running on a schedule throughout the day.